`Access token is required` (`-32001`) is an authentication error from the Zoom MCP server. According to the troubleshooting guide in the partner-built Zoom plugin for Claude, it appears when the plugin's bundled connector has no token available, so the request reaches the Zoom MCP endpoint without an Authorization header. The remedy is to set the environment variable and then either restart Claude Code or re-enable the plugin:

```bash
export ZOOM_MCP_ACCESS_TOKEN="YOUR_ACCESS_TOKEN"
```